**Q: I installed the Claude Code extension for VS Code and the chat works, but my terminal can't find `claude`. Shouldn't the extension have installed it?**

It doesn't. The VS Code extension includes its own copy of Claude Code, but that copy is for the chat panel and doesn't add the `claude` command to your terminal. This holds for VS Code's integrated terminal as well as external ones.

To run `claude` in any terminal, install the standalone Claude Code CLI (command-line interface). If your shell still can't locate the command after that installation, verify your PATH. Once the CLI is installed, it shares conversation history and Claude Code settings with the extension.